**Claude Tag in Grid channels spanning different Claude organizations**

Claude Tag refuses to answer in a channel shared across Slack Enterprise Grid workspaces that belong to different Claude organizations, each with its own settings and plan. It posts a refusal message instead of a reply. No per-channel override exists. The same lack of an override applies when every workspace belongs to one Claude organization, the case in which Claude uses only the organization's **Slack** page settings.